An administrator swaps the earlier Claude for M365 store back in on Windows, yet some old chats still don't show. In a third-party platform deployment where the user doesn't sign in with a Claude account, the cause can be what those chats were saved under. Some wait for Office to supply the Entra ID sign-in, which it may not have done since the new local storage was created; builds lacking nested app authentication never will. Others sit on disk unlisted because the new local storage has a different per-installation identifier.